An IT lead is torn. Restricting the most capable model would hold his engineers back, yet he has just watched someone use it to correct one misspelled word in a project's documentation.

Block kept access wide and worked on model choice. Bradley Axen, Head of AI Capabilities at Block, said in an Anthropic interview dated October 8, 2026, that Block gave anyone in a technical role full access to the most frontier models, because a big part of its strategy is always working at the edge of what's possible. Speaking of Claude Fable 5, he also said, "Using Fable to fix a typo in a README is a very bad use of resources." Block therefore needed better systems for suggesting models, and had been building an auto-selector that helps employees choose which model to use, and when. Its multi-agent systems, mixing larger and smaller frontier models, helped too.